Swapping in a new token, renaming a credential, or changing where a secret is placed in outbound requests does not require a new credential in Claude Managed Agents vaults, the beta feature that stores per-user credentials. Each is an in-place update to the existing record. A new token replaces the secret values, and a rename sets `display_name` (`displayName` in Java and PHP, `DisplayName` in C# and Go). The placement change exists for environment variable credentials alone and goes through `injection_location`.